# Why telemetry starts off with a bootstrap server

If your Claude Desktop on third-party (3P) devices load their configuration from a bootstrap server, they send no essential or non-essential telemetry unless the server's response turns it on. The app treats `disableEssentialTelemetry` and `disableNonessentialTelemetry` as `true` until the response gives them a value, which is the reverse of their ordinary default of `false`. To continue sending product analytics, setting one key isn't enough: the response has to set both `disableEssentialTelemetry` and `disableNonessentialTelemetry` to `false`.